An online bookstore's recommendation service was supposed to stop using its long-lived Claude API key. The team injected all the variables for short-lived, identity-based login, redeployed, and saw no errors. Yet the service is still authenticating with the old key.

The cause is the Anthropic SDK's credential precedence. `ANTHROPIC_API_KEY` ranks above the tiers used by Workload Identity Federation (WIF), which trades a JWT from an identity provider for a temporary Anthropic access token. Since the first source with a credential wins, a forgotten key overrides federation silently, even when variables such as `ANTHROPIC_FEDERATION_RULE_ID` and `ANTHROPIC_IDENTITY_TOKEN_FILE` are present.

To finish the move to WIF, the team must confirm that `ANTHROPIC_API_KEY` is unset everywhere the workload runs: the container environment, CI secrets and shell profiles. The CLI command `ant auth status` then reports which source won.